**Default behavior of the Claude Tag sample gateway**

The sample gateway for Claude Tag's federated agent access admits, by default, only the subjects listed in its configuration. A subject is the agent identity carried in a token. For each agent it rejects, the sample gateway logs the verified subject, which gives you the value to examine when a channel's requests are refused and the list may be out of date.